**Treating the agent's whole workspace as suspect**

A data team lead plans to have an agent read web pages and run downloaded scripts, while a dozen analysts launch sessions. She wonders whether the safeguards rely on any of these behaving honestly.

The openshell-policy threat model in anthropics/claude-quickstarts, which covers Claude Managed Agents sessions with tools in NVIDIA OpenShell sandboxes, places all of them on the untrusted side. It does not trust the agent, everything the agent reads, or any process in its sandbox. That covers the pages and the scripts.

The analysts get narrow trust. Whoever can create sessions is trusted only to choose among the environments and agents that the operator listed, and with nothing beyond that choice. Consistent with this, the sandbox supervisor enforces the network policy outside the agent's process.